An administrator using a self-written IAM policy to configure Enterprise Frontier Safeguards, in beta on Claude Platform on AWS, needs more than storage permissions. Changing the Compliance API setting calls for `UpdateComplianceSettings`. The organization's policy for new workspaces is read with `GetAccountWorkspacePolicy` and edited with `UpdateAccountWorkspacePolicy`. Seeing which approvals Anthropic has given the organization takes `GetAccountPrograms`. All four are `aws-external-anthropic` actions.